**Letting Claude read one reference file out of several**

So that Claude reads only the reference file that applies, a skill covering several domains or frameworks can be split by variant, with each variant in a file of its own. Consider a `cloud-deploy/` skill: `references/aws.md`, `references/gcp.md` and `references/azure.md` sit in the references folder, and the workflow and the selection among them go in SKILL.md, the skill's main file. That example, which is illustrative, and the advice behind it come from the skill-creator skill in the anthropics/claude-plugins-official repository, under the label "Domain organization".